A second-year student named Tom is assembling his Evidence outline and finds two kinds of holes. One topic has no rule written under it at all, and another has a rule but no case showing it applied.

Tom built the outline with `/law-student:outline-builder`, a skill of the law-student plugin in Anthropic's claude-for-legal repository. The empty topic carries `[GAP — fill from class notes]`, which the skill uses when it has no reliable source for a topic. It won't invent a rule there, so Tom fills the slot from his own notes. The second hole carries `[NEEDS CASES — rule stated but no illustrating case]`, meaning the rule is present but the case illustration is missing. The skill is designed to scaffold an outline while the student fills in rules from notes and the casebook.